**Pre-launch checklist: name the exact cloud offering before shipping fallback credit**

Use this list before releasing a hand-written refusal retry on a cloud platform. Fallback credit (beta, Messages API only) lets the retry send the refusal's `fallback_credit_token` so that content the first model read from its cache is billed at the read price on the second model. AWS, Google Cloud and Microsoft Foundry each have several Claude offerings, and support differs among them.

1. **On Microsoft Foundry, check the model.** The offering hosted on Azure supports fallback credit for Claude Opus 5.5, Claude Opus 5, Claude Sonnet 5.6 and Claude Sonnet 5.5. A plan involving Claude Opus 5.6, a Claude Fable model or a Claude Mythos model falls outside that list. The offering hosted on Anthropic has beta support for Claude Opus 5.6, Claude Fable 5.2, Claude Fable 5.1, Claude Fable 5, Claude Mythos 5.2 and Claude Mythos 5.1, along with those four.

2. **On Google Cloud, check who manages the offering.** With Claude Models on Google Cloud (Google managed), choose between `fallback-credit-2026-07-01` and `fallback-credit-2026-06-01`. The Anthropic managed offering allows those two plus `server-side-fallback-2026-07-01` and `server-side-fallback-2026-06-01`.

3. **On AWS, tell Bedrock apart from Claude Platform on AWS.** Amazon Bedrock and Amazon Bedrock (bedrock-runtime) are limited to the two `fallback-credit` header values. Claude Platform on AWS additionally accepts either `server-side-fallback` value.

4. **Send the beta twice.** It belongs on the first request and on the retry.

5. **Confirm the retry is eligible.** It must repeat the prompt, tools and thinking blocks exactly and can't set `fallbacks`. Batch processing neither returns nor redeems tokens.